# Decision guide: testing two system prompts against the same history

Suppose a team has a long conversation on a message thread (beta on the Claude API, header `message-threads-2026-08-12`) and wants to compare how two system prompts continue it. A message thread stores the conversation, `system`, and `tools` on the server, and the SDK helper manages its requests.

**Can the live thread take the new prompt?** No. Once a thread has a response, the helper refuses a turn whose `system` or `tools` differ. Fixed fields are guarded elsewhere: the API rejects a request that changes one. A second thread is required, and the helper has two ways to start one.

**Option A: fork.** `thread.fork()` duplicates the conversation, the fields, and the request options unchanged, and it sends nothing. The fork's first turn is a new create request carrying the whole conversation, so an update applied before that turn can set a new `system`, new `tools`, or a new fixed-field value.

```python
variant = thread.fork()
variant.update(...)  # before the fork's first turn
```

After that first turn, the original and the variant run independently.

**Option B: params.** `thread.params` holds the helper's fields plus the full conversation. Edit them, then pass them to the method that creates a helper.

**Choosing:**

1. Should the comparison begin at an earlier point? Use the params with `messages` cut back. A fork always starts from the whole conversation.
2. Does the model use preserved thinking? For a `system` or `tools` change, use the params and leave out the thinking blocks, because a fork keeps them.
3. Neither applies? Fork and update.